Re-enabling a webhook endpoint for Claude Managed Agents is done in the Console, and it leaves a gap: whatever was emitted during the disabled period never arrives. Listing or fetching the affected resources shows their current state. It also helps to fix the cause first, which is one of three things: a redirect response (`3xx`), a URL pointing at a non-public IP, or sustained delivery failure. The auto-disable mechanism names the cause in `disabled_reason`.